Cloud sessions are Claude Code sessions that run in the cloud instead of in your terminal. You can run additional ones from claude.ai/code, beyond whatever you have open in the terminal. The `&` command sends a session to the cloud. For switching contexts between local and cloud sessions, Claude Code also offers the `--teleport` flag.